Quickstarts and Courses share a trait that sets them apart from the other Claude learning resources: neither is hosted on platform.claude.com. The Quickstarts, which are deployable applications built with the Claude API, are on GitHub in the repository anthropics/claude-quickstarts. The Courses, which are step-by-step lessons on building with Claude, are on academy.claude.com at https://academy.claude.com/courses.